A junior programmer at a language school has been asked to build the enrolment form: a box for the student's name, a longer space for notes, a drop-down for the course level, and a field where several weekdays can be ticked. The school's application uses DevExpress WinForms, and she doesn't know the input controls yet.

The Dx Winforms plugin from DevExpress, found in the Claude marketplace, includes `devexpress-winforms-editors`, a skill for the DevExpress WinForms Editors suite. It covers every editor under `DevExpress.XtraEditors`. That includes the `BaseEdit` hierarchy, with members such as `TextEdit`, `ButtonEdit`, `MemoEdit`, `ComboBoxEdit`, `ImageComboBoxEdit`, `CheckedComboBoxEdit` and `LookUpEdit`. Because the skill takes in the whole namespace, any `DevExpress.XtraEditors` editor she picks for the form falls within it.